Deleting dead code happens every day for Boris Cherny, because he has a routine that does it on that schedule. It is one of dozens his team runs. The candidates, he told Ramp's Rahul Sengottuvelu and Austin Ray on Office Hours, are tasks shared daily by all engineers: reviewing code, looking after a PR, responding to feedback. The Claude Code creator pictures these as a horizontal slice across a group of engineers' work, handled by loops and routines.